**Code review: a Claude tool loop that answers only the first call (Python SDK)**

The client under review offers Claude `get_weather`, `get_time` and `batch_tool`, a meta-tool that wraps several calls to the other tools. Its helper `process_tool_with_maybe_batch(tool_name, tool_input)` runs an ordinary tool directly and unpacks the `invocations` of a `batch_tool` call. The submitted code was:

```python
tool_call = [block for block in response.content if block.type == "tool_use"][0]
MESSAGES.append(
    {
        "role": "user",
        "content": [
            {
                "type": "tool_result",
                "tool_use_id": tool_call.id,
                "content": process_tool_with_maybe_batch(tool_call.name, tool_call.input),
            }
        ],
    }
)
```

**Missing assistant turn.** Claude's full reply belongs in the history, as `{"role": "assistant", "content": response.content}`, before the message that carries the results.

**Dropped calls.** The `[0]` covers a lone `batch_tool` call, because that is one `tool_use` block: the helper executes each wrapped invocation and returns the outputs newline-joined as one `tool_result`. It does not cover direct parallel calls, which Claude may still make. Every `tool_use` block needs its matching `tool_result`, and all of them share the content list of one user message.

The corrected version matches the Claude Cookbook notebook "Encouraging parallel tool calls with a batch tool" (March 5, 2025):

```python
tool_calls = [block for block in response.content if block.type == "tool_use"]
MESSAGES.append({"role": "assistant", "content": response.content})
MESSAGES.append({
    "role": "user",
    "content": [
        {
            "type": "tool_result",
            "tool_use_id": tool_call.id,
            "content": process_tool_with_maybe_batch(tool_call.name, tool_call.input),
        }
        for tool_call in tool_calls
    ],
})
```

After these appends, send `MESSAGES` in a new request.

**What to compare against.** In that notebook's recorded run, `claude-sonnet-5-5` called `get_weather` and `get_time` directly. It received the two results together in a single user message and finished in one follow-up: "In San Francisco, CA, it's 12:32 PM, and the weather is sunny and 72°F."